**Q: I set up `customHeadersHelper` thinking the token would only ever go to my gateway, and that MCP calls would get it too. Is either of those right?**

Neither one is. `customHeadersHelper` (Claude Code v2.1.341 or later) runs your command to generate HTTP headers, and Claude Code adds those headers to model requests, including model requests that don't go to your gateway.

If the key is set in a managed settings file or MDM policy, the headers also go on Claude apps gateway requests, such as sign-in.

Other traffic doesn't carry them. MCP, WebFetch, plugin marketplace, and telemetry requests all go out without the headers. Also note that a request carrying the helper's headers does not follow redirects.